**Q: Orphan records get cleaned up automatically, right?**

No. The data-consolidate skill in Anthropic's Claude for Manufacturing plugin proposes no automatic fix for a Class 1 orphan record, meaning a record whose key does not exist on the other side of a join. It treats an orphan as a question rather than a formatting problem. The skill reports the orphans with their quantities and dates, and it states which of three explanations the surrounding evidence supports. For production output against a missing work order, those explanations are an unauthorized job, a work order deleted after the fact, or two exports taken from different dates. It also checks the date window that each export covers before concluding anything.